**Giving slow deciders more time**

Luis builds an invoice viewer for bookkeepers, shown inside Claude. His users often leave the save prompt open while they check figures, and after a minute his code receives an error. He has been considering an automatic retry.

The viewer is an MCP App, an MCP server's interactive UI, and a longer wait is built into `app.downloadFile` (`@modelcontextprotocol/ext-apps` 1.1.2 or later). The MCP Apps SDK waits 60 seconds for a result by default, then rejects with a message that includes `Request timed out`. Passing `timeout`, in milliseconds, in the second argument raises that limit:

```ts
const { isError } = await app.downloadFile(
  { contents },
  { timeout: 600_000 }
);
```

This TypeScript call, with `contents` holding the files, waits up to ten minutes. A retry is the wrong fix: if the same view sends a second request while the **Download file** dialog is open, one of the two ends with `isError: true`.